**Q: I started the claude-for-legal law-student setup from inside a project folder and got a warning about being "project-scoped". What's that about, and what are my choices?**

A: That is the install scope check in the cold-start-interview skill. If the working directory is inside a project rather than your home directory, the skill has Claude warn once that the plugin may be project-scoped and so able to read only files in that directory. You are asked to confirm one of two options before proceeding. You can continue with project scope and move your files into the folder. Or you can pause and reinstall user-scoped, following QUICKSTART.md, if you want documents read from places such as Downloads, Documents or Dropbox. When the working directory is your home directory, the check is skipped silently.